**Forum thread: building an admin page that browses agent memories**

**Dana:** I am adding an internal page where editors browse what our Claude Managed Agents agent has saved. We use memory stores (beta) on the Claude API. Can something other than the agent read those documents?

**Ravi:** Yes. Each memory in a store is addressed by a path, and developers can read and edit it directly through the API or the Claude Console. That access supports tuning, importing and exporting. To list memories, call `GET /v1/memory_stores/{memory_store_id}/memories` with the store's `id`, which starts with `memstore_`, as in `memstore_01Hx...`. It is the same value that you pass when attaching the store to a session. Your page is in Go, so the field is `ID`, next to `Name` and `Description`. C# uses the same capitalization.

**Dana:** My first list request came back with a `400`. I set headers myself, and I appended `agent-memory-2026-07-22` to the `managed-agents-2026-04-01` that we already send.

**Ravi:** That pairing is rejected on memory store calls. The Claude API, Claude Platform on AWS and Claude Models on Google Cloud (Anthropic managed) all return `400` for it. Swap the old value out and send `agent-memory-2026-07-22` alone. Amazon Bedrock goes the other way and takes only `managed-agents-2026-04-01`.

**Dana:** Will the swap reshuffle my list or break the folder view?

**Ravi:** No. That endpoint behaves identically under either header. The server defines a stable order, and `path_prefix` and `depth` work the same way.

**Dana:** What happens if an editor overwrites something useful?

**Ravi:** Every change to a memory creates an immutable memory version. Those versions give you an audit trail and point-in-time recovery.